**Q: Could an artifact be used to get around our connector tool rules? Say we switched a tool off, or set it to need approval each time, and Claude builds an artifact that calls it.**

It can't bypass them. In Claude Desktop on Claude for Government, artifacts are held to the same tool settings that apply when Claude calls a connector directly. If an administrator has turned a connector tool off, a call to it from an artifact is refused. If a tool needs approval on every use, an artifact can't run it until the user approves that specific call. The policy you set for a connector tool therefore covers both routes, Claude's own calls and calls made from an artifact.